The versioned extensions framework in the fifth spec release of the Model Context Protocol (MCP) is a formal path for adding things like interactive UIs and long-running work without changing the core protocol. MCP Apps and Tasks now ship under this framework. Anthropic's Claude changelog described the change on July 28, 2026, under the label "Standardized extensions."